Python SDK 2.16.0, TypeScript SDK 1.16.0 and Go SDK 2.17.0 are the minimum versions whose tool runners act on the permission outcome of Claude Managed Agents (beta) custom tool calls. Environment workers in those versions, and in later ones, handle the same logic for `allow`, `ask` and `deny`. Older tool runners and environment workers can run denied calls. Even on a qualifying version, sending the confirmation for an `ask` call remains the task of your application.